**Having built research pipelines before, I care about how conflicts and missing information get surfaced. What does the research-agent demo's summarize command do about them?**

It gives them two separate parts. The `/summarize` slash command in the research-agent demo of anthropics/claude-agent-sdk-demos, Anthropic's GitHub repository, has Claude report both Contradictions and Uncertainties and Knowledge Gaps.

Contradictions and Uncertainties, the fourth part, covers areas where sources disagreed, information that couldn't be verified, and topics needing more research. Knowledge Gaps, the fifth part, covers questions that couldn't be answered, areas with limited information, and recommended follow-up research. Both point toward further work: the first flags topics that need more investigation, and the second asks Claude to recommend the follow-up research.